To find out which Plugins a Claude Tag Bundle holds, a developer sends a GET request to `/v1/organizations/claude_tag/bundles/{bundle_id}/plugins` on the Claude API. What comes back is the list of Plugin identifiers for the Bundle named in the URL, meaning the Plugins that load in sessions that can use it. This organization endpoint for Claude Tag is in beta, and its name is Get Bundle Plugins.